**Whose job is the silent gap, the API's or mine?**

*Chatty question, sorry. Our travel assistant has a web version and a voice version, both on the Claude API, and both go quiet for a while mid-response. Do I fix that in the request or in the frontend?*

Either side can do it. In the request, the `display` field on the thinking configuration can stream a readable summary or, on some models, progress notes between tool calls. Note that some models send the summary only after thinking ends.

From the application, the web version can show a status line naming the current tool, such as "Running flight search". The voice version can speak a short holding phrase, like "Let me check that", when a tool call starts. Both fill the same gap.